A grocery distributor exposes two internal services to Claude, one for stock levels and one for delivery schedules. After issuing several certificates in a day, the developer isn't sure that the latest covers both names or that she kept the right private key.

Two OpenSSL 3 commands answer this for an MCP tunnel in Claude Enterprise with your own certificates. She runs them where she keeps the server certificate `tls.crt` and its key `tls.key`:

```bash
openssl x509 -in tls.crt -noout -ext subjectAltName
[ "$(openssl x509 -in tls.crt -noout -pubkey)" = "$(openssl pkey -in tls.key -pubout)" ] && echo "key matches"
```

The first must show each route's hostname, or the wildcard for her tunnel domain, as a `DNS:` entry. The second compares the public key in the certificate with the one derived from the key file. It must print `key matches` with no passphrase prompt. The certificate also has to pass the trust check against `ca.crt`.